Cache reads above zero are a sign that prompt caching is really working in a Claude API application. The check matters when a developer says "we already stream and cache, what's left?" Before other latency changes are listed, the code or logs should confirm that streaming and caching do what the developer believes. Only then does the answer move on to the remaining changes that fit the application.